The "Task setup" question in the multi-agent-swarm plugin's launch command asks "How would you like to define tasks?" and offers three options: File (a task list file is ready), Guided (create tasks interactively) and Custom (another approach). If the user picks File, the command asks for the file path and validates that the file exists and has the correct format. Picking Guided starts iterative task creation. This Claude Code slash command appears as an example in the command-development skill of Anthropic's plugin-dev plugin.